Claude Desktop can reach PDF tools such as conversion, merging and splitting by way of the Avanquest PDF API. The connection between the two is an MCP (Model Context Protocol) server that makes the API's tools accessible to the desktop app. That server appears among the plugins of the Claude marketplace (claude.com/marketplace/plugins), where it is called the Avanquest PDF API Extension.